**Q: The custodian's balance and the portfolio platform's balance differ a little and carry different as-of times. That's just timing as far as `/pre-meeting` is concerned, isn't it?**

Yes, provided the difference matches the gap between the two as-of times. The `/pre-meeting` skill in Anthropic's Claude for Financial Advisors plugin puts it this way: "Different as-of times are lag, not conflict." A custodian's balances and a portfolio platform's can carry different as-of times, and a difference that matches that gap is expected and is not a material conflict. The skill tells Claude to show each figure's as-of date beside it.